**Q: Filtering by several user IDs in the Claude Enterprise Admin API: comma-separated?**

Use bracket notation instead of a comma-separated value. List parameters in the Claude Enterprise Admin API are serialized by repeating the parameter name, followed by `[]`, once for each value. A query for two members looks like this:

```
user_ids[]=user_01AbCdEfGh&user_ids[]=user_01JkLmNoPq
```

A third member would mean a third `user_ids[]=` pair. The other list filters, `status[]` and `actor_ids[]`, follow the same pattern of one repetition per value. This applies to the spend limit and increase request endpoints, which are in public beta and available to organizations on Claude Enterprise plans with usage credits enabled.